A design manager notices that every spec reaching her team ends with a list of unresolved items. Nobody's name is attached, so nobody answers them, and the same questions come back halfway through the build. She asks the product managers to change how they request their drafts.

The fix in Claude Cowork is to say who the open questions are for. A prompt for a PRD (product requirements document) can end with:

```
flag every open question for design review
```

The words "for design review" give each unresolved item a clear next owner, so it doesn't sit in a list that nobody picks up. Before a draft goes to her team, its author should confirm that every flagged question is one they actually left open. Cowork fills gaps with reasonable guesses, and design review is where unchecked guesses get caught.